**Command refused although an ask rule matches it**

A Bash or PowerShell command in Claude Code can be refused with no prompt even though the session has an ask rule for that exact command. The cause is a wider deny rule covering the same command. Version 2.1.319, released on November 6, 2026, made refusal the result in this overlap between a session's exact ask rule and a broader deny rule.